**One IAM role, three jobs: the EFS transcripts role**

Writing transcripts, removing them and probing the setup all pass through a single role in a customer-held Amazon S3 bucket for Enterprise Frontier Safeguards (EFS) on Claude Platform. The `aws:SourceIdentity` value, which names the caller's purpose, decides which job a session may do. The details follow Anthropic's review-only Terraform file. Customers run only the file from the **Connect storage** dialog box.

The role is named `anthropic-efs-<role_digest>-transcripts` and its policy `anthropic-efs-transcripts-<bucket_name>`. It is defined with the review role in `aws_iam_role.transcripts_and_review`, which depends on the bucket policy and the other five roles. Destroying those five removes both.

**As `anthropic-efs-transcripts`**, the role may call `s3:PutObject` on `transcripts/*`. `TranscriptsWritesNamingTheKey` requires `s3:x-amz-server-side-encryption` to be `aws:kms` and `s3:x-amz-server-side-encryption-aws-kms-key-id` to be the bucket key's full ARN. It adds `Null = { "s3:if-none-match" = "false" }`, so the write must carry `If-None-Match` and S3 refuses it when the name is taken.

**As `anthropic-efs-transcripts-removal`**, it may list versions and permanently delete them (`s3:DeleteObjectVersion`) under `transcripts/*`.

**As `anthropic-efs-transcripts-check`**, it is confined to `transcripts/test-setup/*`, where it writes a probe, lists its versions and deletes it. It cannot read the probe. The verify role differs here: `ProbeUnderVerifyPrefix` includes `s3:GetObject` and `s3:GetObjectVersion` on `verify/*` and `safeguards-data/verify/*`.

Three neighboring roles keep permanent deletion to their own prefixes in the same way. Media-erasure has it on `media/*` and `safeguards-data/media/*`, and verify on its two probe prefixes. Review has it on `review-cases/*`, `review-summaries/*` and `review-notices/*`, with identity `anthropic-efs-review-removal`.